When was each revision of an agent made, and what version did it get? A Java program working with Claude Managed Agents (a beta API in the Java SDK) can answer both by walking through every version of the agent and reading two accessors per entry: `version()` for the version and `updatedAt()` for its update time.

```java
for (var version : client.beta().agents().versions().list(agent.id()).autoPager()) {
    System.out.println(version.version() + " updated at " + version.updatedAt());
}
```

The iteration comes from `client.beta().agents().versions().list(agent.id()).autoPager()`, with the agent's ID as the argument to `list`.